`BetaToolResultBlockParam` represents a tool result written by hand in the C# SDK for the Claude API. Its constructor takes the ID of the tool use block being answered, and `Content` holds the output. The block goes into a `BetaUserMessageParam`. In the beta tool runner, one `PushMessages(...)` call sends the assistant turn first (`assistantTurn` below, a `BetaAssistantMessageParam`), then the result, then an optional follow-up.

```csharp
var toolResult = new BetaToolResultBlockParam(toolUseBlock.ID)
{
    Content = await getWeatherTool.ExecuteAsync(toolUseBlock, default),
};

runner.PushMessages(
    assistantTurn,
    new BetaUserMessageParam { Content = new List<BetaContentBlockParam> { toolResult } },
    new BetaUserMessageParam { Content = "Answer in one sentence." }
);
```